Amara is writing a thin HTTP wrapper for her team's certificate lookups and wants to trim it down. She sees that the request headers are marked optional and considers dropping all of them.

One of them has to stay. The Get Tunnel Certificate endpoint of the Claude Tunnels API (`GET /v1/tunnels/{tunnel_id}/certificates/{certificate_id}`) accepts three headers that are each listed as optional: `anthropic-version`, a string; `anthropic-beta`, an array of AnthropicBeta values; and `anthropic-workspace-id`, a string. Despite that label, the Tunnels API is in research preview and requires the beta header with this value:

```
anthropic-beta: mcp-tunnels-2026-06-22
```

Amara therefore hard-codes that header in the wrapper and exposes `anthropic-version` and `anthropic-workspace-id` as optional arguments. She keeps the wrapper small enough to revise quickly, since the Tunnels API may change without a deprecation period.